"Prompt of the week" is a gallery that a design school's developer wants to fill with good staff questions and Claude's answers. Events from Cowork and Claude Code already stream to the school's log collector, but the wording of the exchanges isn't in them.

That stream is OpenTelemetry logging, which does include user prompts and assistant responses, but only subject to the content-capture settings an admin configures. Those settings are the first thing to check with the admin.

The other route is the Compliance API, limited to Claude Enterprise organizations. Its transcripts contain prompts and responses for local sessions (on users' machines) and remote sessions (in the cloud) alike. For a local session, call `GET /v1/compliance/apps/sessions/local/{session_id}/messages` with a Compliance Access Key that has the `read:compliance_user_data` scope. An Admin API key gets 403 Forbidden.